Hafiz manages the accounts for two family businesses, a car workshop and a tuition centre, each kept as its own company in Taokeh, the accounting software for Malaysian small businesses. He wants Claude to work with the workshop's books, and he wants to be sure he is not opening up the tuition centre's at the same time.

The sign-in for the Taokeh connector settles this. Sign-in uses OAuth and goes through a consent screen. Before anything is granted, that screen names the company and the access being given. Hafiz can read it, check that it shows the workshop, and see what access he is agreeing to before he continues.

Each connection is bound to that one company. A connection Hafiz grants for the workshop links Claude to the workshop's books and does not extend to the tuition centre.